**`Bus error` during a Claude Code session**

`Bus error`, printed by the shell when a running Claude Code session exits, can mean that Claude Code lost the ability to read its own executable file from disk. This is one possible cause of the message. The file might have been truncated while the session ran, or deleted on network storage. To continue, start a new session. For an installation on network storage, follow Claude Code's procedure for installing on network storage so that upgrades don't remove a binary that running sessions still need.